**Worked example: recovering from a failed approach in Claude Code**

This walkthrough follows a scenario from Anthropic's guide "Using Claude Code: session management and 1M context" (April 15, 2026).

*The situation.* Claude reads five files, attempts an approach, and the approach does not work. The session's context, meaning everything the model sees when it writes its next response, now holds both the useful file reads and the failed attempt.

*The instinctive reply.* A user may be inclined to type:

```
that didn't work, try X instead.
```

That message continues the session with the failed attempt still in context.

*The alternative.* According to the guide, rewinding is often the better approach to correction. Double-tapping Esc, or running `/rewind`, lets the user jump to any previous message and re-prompt from that spot. Messages that came after the chosen point are dropped from the context. Here the better move may be to return to the moment just after the file reads and restate the request with the new knowledge:

```
Don't use approach A, the foo module doesn't expose that—go straight to B.
```

*The result.* The five file reads remain available, the failed attempt is gone, and the lesson it taught survives in the new prompt.

*Letting Claude write the lesson.* The user does not have to compose that summary alone. Using "summarize from here" or the `/rewind` slash command, Claude can sum up what it learned and produce a handoff message. The guide likens it to a message sent to the previous iteration of Claude by its future self, which tried something and found that it didn't work.